**Why Claude limits may drain faster in some sessions**

Retrieving multiple sources and writing comprehensive responses can consume a Claude user's usage limits more quickly than ordinary chatting. That pattern describes sessions that use Research, the feature in which Claude runs a series of searches and returns a cited answer. The limits that govern standard Claude conversations are the ones that apply to Research too, so a Pro, Max, Team, or Enterprise subscriber may simply reach them earlier when researching.